**Q: Why would Anthropic nudge `top_p` by such a tiny amount in May 2025, and could I undo it?**

The stated goals were higher answer quality and fewer tool errors. `top_p` is the nucleus sampling parameter in the Messages API, and on May 22, 2025 its default value changed from 0.999 to 0.99 for all models. Requests that left the parameter unset picked up the new value.

Reverting was a matter of setting the earlier value explicitly:

```json
"top_p": 0.999
```

One later caveat: on Claude Opus 4.1, launched August 5, 2025, you could specify `temperature` or `top_p`, but not both.